`requires_organization_key` and `unavailable` are `comments_status` values in the Compliance API's Security posture schema, and they differ in what a retry can do. The first means that the API key was not created in the organization, as with a key for the parent organization; every `comment` is `null` and retrying does not help. The second means that comments could not be read for that response. A later request might succeed, although some causes persist until the customer acts.